**My logs show several API requests from what I thought was a single `tool_runner` call. Is that a bug?**

That is how the runner in the Anthropic Python SDK is designed. `client.beta.messages.tool_runner`, found in the SDK's `beta` namespace, handles tool calls for you, and every iteration over it sends one API request.

```python
runner = client.beta.messages.tool_runner(
    max_tokens=1024,
    model="claude-opus-5-6",
    tools=[get_weather],  # a function decorated with @beta_tool
    messages=[{"role": "user", "content": "What is the weather in SF?"}],
)
for message in runner:
    print(message)
```

When a response includes a call to one of the tools that you supplied, the runner executes that tool. The result goes back to the model in the following iteration, and that iteration is another request. A conversation in which a tool gets called therefore shows up as more than one request.